Grader faults sometimes emerge well into tuning a Claude-powered app, even on an eval that passed vetting before round one. A rubric may mishandle a single feature, or a reference answer may be out of date, and eval hill-climbing can uncover this only after several rounds. There is no contradiction here: the initial trustworthiness check showed that the eval was sound at the start of the hill-climb, and its assurance extends no further than that.